A backend developer at a small logistics firm keeps a spreadsheet listing what each of her agent runs had attached to it. The sheet has drifted out of date, and she wants to ask the service directly about one attached item whose ID she already has.

The Claude API has a beta endpoint for this called Get Session Resource. It belongs to Managed Agents, where a session is an agent session and its resources are items such as a GitHub repository, a file or a memory store. The endpoint returns one resource at a time:

```
GET /v1/sessions/{session_id}/resources/{resource_id}
```

She puts the session's ID and the resource's ID into the path and sends a GET request. The example request for this endpoint includes the beta header `anthropic-beta: managed-agents-2026-04-01`, so she adds it to her call.